**Q: I only have nine months of monthly data. Am I right that the marketing plugin would want any forecast from that marked as low confidence?**

Yes. The performance-report skill in Anthropic's marketing plugin says forecasts built on fewer than 12 data points should be flagged as low confidence, and nine monthly values fall under that line. It gives three further caveats. Short-term forecasts of 1-3 months are more reliable than long-term ones. External factors such as market shifts, competitive moves and economic changes can invalidate a forecast based on trends. And forecasts should always be presented as ranges, not as exact numbers.